An infrastructure engineer named Tomás maintains scripts that configure his university lab's Claude API organization. One script already reads the organization's compliance configuration, and now he has to add a step that changes it. He spends a few minutes looking for a second URL before noticing that he already has the right one.

Among the Claude API's beta organization endpoints, Update Compliance Settings is the operation that updates an organization's Compliance Settings. It shares its path with Get Compliance Settings, the operation that retrieves them, and the HTTP method tells the two apart:

```
GET  /v1/organizations/compliance_settings
POST /v1/organizations/compliance_settings
```

The first line retrieves the settings and the second updates them. Tomás can therefore keep one path constant in his script and send POST to `/v1/organizations/compliance_settings` whenever the step is meant to make a change.